A general counsel has decided that the company will not act on one flagged policy shortfall. He wants it off the weekly list of open items, but he also wants his successor to be able to find the decision and who made it.

Mode 4 of the gap-surfacer skill, in the regulatory-legal plugin of Anthropic's claude-for-legal repository, handles this by risk-accepting the gap. He runs `/regulatory-legal:gaps --accept` with the gap ID, then gives a Rationale and the name of someone with authority:

```
/regulatory-legal:gaps --accept GAP-002
Rationale: "Requirement applies only to [condition we don't meet]. Revisit if [trigger]."
Accepted by: [name with authority]
```

The status becomes risk-accepted. The gap falls out of the open-gaps report, which clears his list. It is not deleted and stays in the tracker, because the skill holds that a decision not to fix something should be documented.